A grant writer spent an hour with Claude last month working out a budget narrative, and now she is scrolling through her chat list to copy the good paragraphs into a fresh conversation. Claude's chat search does that work for her. She can prompt Claude to search her previous conversations, find the relevant information across sessions, and reference specific details in the new chat.

Chat search is available on paid plans (Pro, Max, Ultra, Team, and Enterprise) on the web, Claude Desktop, and the Claude Mobile apps. One exception matters if her nonprofit is on an Enterprise plan: when an organization uses customer-managed encryption keys, past chats can't be searched, because the conversation content is encrypted.